**Distinct counts over a date range of skill usage**

Adding up daily distinct counts can count the same thing twice when it appears on several days. The Claude API's Get Skill Usage endpoint, for Claude Enterprise organizations with a `read:analytics` key, avoids this over a date range. Depending on the field, the range value is exactly recomputed for the window, approximated (typical error under 2%), returned as null, or, for creation-event counts that cannot overlap between days, summed exactly; the field's description identifies the method. Addable counters are simply totaled across days. This behavior belongs to rollup mode, which `starting_date` turns on for `GET /v1/organizations/analytics/skills`.